`disabled = {}` turns off a multiagent setting on a Claude Managed Agents agent in the Anthropic Terraform provider. Write it inside `subagents`, `workflows`, or `advisor`, the three settings of the `multiagent_20261001` type:

```hcl
workflows = { disabled = {} }
```

Deleting one of those settings from the Terraform configuration has a different effect. The agent keeps whatever value it currently has, so an enabled setting stays enabled.